**Running a skill from a GitHub Actions workflow**

To have a GitHub Actions workflow run a skill instead of a written instruction, put the skill's slash invocation in the same field that would hold the written instruction. The Claude Code GitHub Action, which runs Claude Code inside repository workflows, takes both forms through its `prompt` input. Either of these two lines is a valid value, provided the `code-review` plugin is installed for the second one:

```yaml
prompt: "Generate a summary of yesterday's commits and open issues in ${{ github.repository }}"
prompt: "/code-review:code-review --comment ${{ github.repository }}/pull/${{ github.event.pull_request.number }}"
```